Helen is the Primary Owner of an engineering consultancy's Enterprise organization. She has already allowed Claude to click and type in desktop apps for her staff. Now her programmers want the same ability in their coding tool, and she is hunting for a second switch.

She can stop looking. Anthropic's changelog entry of December 4, 2026, on the beta of computer use in Claude Code, states: "If computer use is already on for your organization, you don't need to turn on anything else for Claude Code." Computer use is the capability, off by default, that Owners and Primary Owners of Team and Enterprise organizations enable in Organization settings > Capabilities. Since it is already on for Helen's organization, Claude Code requires no further activation from her. The feature works from the Code tab in Claude Desktop on Mac and Windows, or from the terminal on Mac.